Why is a member's increase request still pending after their cap was raised? In Claude Enterprise's Spend Limits API, setting a limit directly with `POST /v1/organizations/spend_limits` writes the per-user override and never touches the request. To settle the request and write the override together, supply the new cap to `POST /v1/organizations/spend_limit_increase_requests/{id}/approve`, with an Enterprise Admin API key scoped `write:spend_limits`. The Python SDK offers it in the beta namespace:

```python
client = anthropic.Anthropic()

increase_request = client.beta.organization.spend_limits.increase_requests.approve(
    "slir_01AbCdEfGhIjKlMnOpQrSt", amount="75000", suppress_notification=True
)

print(f"status: {increase_request.status}")
```

Pass `suppress_notification=True` when your own system notifies the requester.